For the Claude API's code execution tool, time-based billing begins with a free allowance: each organization receives 1,550 free hours of usage every month. After those hours are used, the rate is $0.05 USD per hour, per container. These terms apply when the tool is billed by execution time, which happens when the request includes neither `web_search_20260209` (or later) nor `web_fetch_20260209` (or later).